Priya has just taken over platform operations at a logistics company, and she inherited a service account that a nightly batch job depends on. Her predecessor kept a spreadsheet of the workspaces it belonged to, but nobody has updated it in months, and she wants the current answer from the system itself.

The Claude API has an endpoint for this, List Workspaces For Service Account, which appears under the beta organization endpoints of the Claude API reference. It lists the workspaces a given service account is a member of:

```
GET /v1/organizations/service_accounts/{service_account_id}/workspaces
```

Priya puts the account's ID in the path and reads the memberships from the response. The call needs an OAuth access token with the `org:admin` scope; an Admin API key is not accepted. Memberships come back only while the service account is active.